**`credential_already_exists`: harmless repeat or real conflict**

The `409` code `credential_already_exists` in the Claude Tag API (beta, for Claude Enterprise organizations) says that a Bundle already has a credential with your hosts and path prefixes, and `error.details.credential_id` gives its ID. How you got there matters. After resending an add request, that credential is usually the one your first attempt created, so nothing further is needed. In every other situation, read the credential before modifying it: the secret inside might belong to someone else, and you can't restore it.